**I'm new to this and would rather not type every step by hand. Is there a guide for getting Claude Gateway onto Google Cloud, and maybe a script that does it for me?**

Both exist. The walkthrough for deploying Claude Gateway on Google Cloud is at https://code.claude.com/docs/en/claude-apps-gateway-on-gcp. For automation, look in the `examples/gateway/gcp` directory of the anthropics/claude-code GitHub repository, where `setup.sh` scripts that same walkthrough from start to finish using `gcloud`. You can read the walkthrough to follow what happens and use `setup.sh` as its scripted form. The script belongs to a set of files that Anthropic provides as a working example rather than a supported production deployment, so adapt it to your environment.